Before a student relies on a diagram that Claude drew in chat, its content needs checking against a real source. Errors are possible that a textbook figure would usually not contain, because Claude makes the drawing for the specific question and does not take it from verified material. Spotting a mistake shows enough understanding to notice one, and being unsure reveals where the student's grasp is shaky. The caution covers Claude's inline visuals, a beta feature on every plan for the desktop apps and claude.ai web, not yet mobile.